**Keeping Claude Desktop users in third-party mode so the analytics block holds**

Choosing Claude.ai at sign-in can take a Claude Desktop user out of third-party (3P) mode. That matters to an administrator who has blocked product-usage analytics with `disableNonessentialTelemetry`, since the block has no effect outside third-party mode. The managed-configuration setting for preventing users from switching out at sign-in is `deploymentMode`.